**My router picks headers by the word "memory". Is that safe?**

*I wrote a small HTTP client for Claude Managed Agents. Anything involving memory gets `agent-memory-2026-07-22`, including the request that hooks a memory store up to a session. Good rule?*

The rule misfires on that last case. Attaching a memory store to a Managed Agents session is a session call, not a memory store call, so it uses the regular Managed Agents beta header:

```
anthropic-beta: managed-agents-2026-04-01
```

Choose the header by the endpoint you're calling. Memory store endpoints take `agent-memory-2026-07-22` alone, and sending both values there returns a 400. Session endpoints take `managed-agents-2026-04-01`, even when a memory store is involved. The Anthropic SDK splits it the same way between `client.beta.sessions.*` and `client.beta.memory_stores.*`.